Sonnet 5.5 at medium effort with prefetch is the lower-cost chat agent option suggested in the Claude latency optimization cookbook of November 2, 2026. Prefetch fetches the claim ahead of time and saves the agent its first lookup. The setting cost $0.0162 per task against $0.0557 for the main pick, Opus 5.5 at low effort with fast mode, prefetch and bigger pages, which the cookbook describes as about a third as much. It scored 97.1%, above the 95% bar, but its p50 (median) task time was 3.9 seconds versus 2.3.